When an organization's Inference hooks endpoint inspects a request and denies it, the request is blocked and the Claude Compliance API records the denial in `GET /v1/compliance/activities`. To trace it to a conversation, read `surface` first (`"claude-code"` and `"claude-ai"` are examples), because the format of `conversation_id` varies with it. Both fields are optional, and the conversation identifier appears only when available. The activity type is `inference_hooks_request_denied`.